**I'm designing memory for a multi-team assistant on Claude Managed Agents. One big store for everything, or split it up? Any ceiling?**

Split it when slices of memory have different owners or lifecycles, and stay within 8 memory stores per session, which is the maximum. A memory store (public beta) is a workspace-scoped set of text documents that persists across sessions.

One pattern pairs a read-only shared-reference store with a read-write per-user store. Another keeps one store per end-user, team or project while every session shares a single agent config. The first pattern in Python, where `reference` and `user_store` are stores you created:

```python
resources=[
    {"type": "memory_store", "memory_store_id": reference.id, "access": "read_only"},
    {"type": "memory_store", "memory_store_id": user_store.id, "access": "read_write"},
]
```

List them all at session creation, the only time stores can be attached.